**Q: I'm new to the Anthropic Terraform provider. How can my configuration get a list of our Workspaces, and what do I have to pass in?**

Use the `anthropic_beta_workspaces` data source. It lists Workspaces and returns them in `items`, a read-only attribute list. No argument is required: `betas`, `ids`, `include_archived`, `include_default`, `max_items` and `user_profile_ids` are all optional, so an empty block is enough.

```hcl
data "anthropic_beta_workspaces" "all" {}

output "workspaces" {
  value = data.anthropic_beta_workspaces.all.items
}
```

Install the provider from `anthropics/anthropic`, its only official source address. The provider is in public beta, and Anthropic warns that breaking changes may require updates to your configuration.